# Decision Guide: Hand Off, Supply Context or Go Elsewhere

Claude Academy's AI Capabilities and Limitations course links uneven model knowledge to Delegation, part of the 4D framework it teaches. Once you know where an AI model is well-stocked and where it is thin, you can choose among three moves: hand the task off, supply context yourself, or go elsewhere.

## Start with the right question

"Does the AI know this?" is the less useful question. The course recommends asking, "How well-represented was this in what it read?" A model's knowledge is shaped by its training data, so representation in that data is the thing to estimate.

## Match the answer to a move

| What you judge about the topic | Move to consider |
|---|---|
| It appeared often, consistently and recently within the training period, which places it in the capability zone | Hand the task off and lean on the model's knowledge |
| Coverage is likely thin, and you hold the relevant facts or documents | Supply them as context |
| The information was never in training data, but it can be fetched | Use web search, retrieval or tool use |
| Coverage is thin and none of these options fills the gap | Go elsewhere |

Web search, retrieval and tool use are product features that exist specifically to patch knowledge gaps. They give the model access to information it was never trained on. Retrieval includes RAG (retrieval-augmented generation) and MCPs (connections built on the Model Context Protocol).

## Record the decision

Keep a list of the tasks that you might delegate, and put one of two flags beside each: the model's knowledge is enough, or you need to bring the knowledge through context, documents or search.